**I figured the scopes for a federated Claude workload were configured on the issuer. Looking at my `fdis_` object, though, I'm starting to doubt it.**

Your doubt is justified. The `fdis_...` object is the federation issuer, meaning the registered OIDC identity provider whose tokens may assert workload identity for your organization. The mapping is the job of federation rules, whose IDs start with `fdrl_`. A rule maps issuer tokens to a service account (`svac_...`, the non-human identity that the token acts as) and to scopes.

So when a workload should act as a different service account or get different scopes, the rule is what you manage. The Admin API's federation-rule endpoints require an `org:admin` access token, the same credential that the issuer and service account endpoints demand.